**Briefing: how Deloitte evaluates Claude Opus 5.5**

*Scope.* Deloitte tests Claude Opus 5.5 on two kinds of work its consultants do regularly: reviewing code for bugs, and analyzing a business problem and recommending what to do.

*Method.* Every task gets a quality standard. Deloitte then finds the lowest effort setting (the control over how much a model reasons, checks and explores before answering) that consistently meets it. The evaluation is run again for each new type of work. Carl Bennett, CIO of Deloitte Consulting LLP, said: "We look at the average, but we also look at what the model got wrong. One missed bug or one bad calculation can matter."

*Code review.* Cases are built with known defects, so Deloitte can count bugs caught, bugs missed and false alarms together. Bennett's reasoning is that scoring only catches can reward a model for raising every possible concern, while scoring only false alarms can make a model that says very little look good as it misses important defects. Opus 5.5 at its lowest effort setting caught 72% of known bugs; Claude Opus 5 at high effort caught 56%. Deloitte also found that Opus 5.5 gave reviewers less noise to work through.

*Business analysis.* The standard is three questions:
- Are the calculations right?
- Is it clear what the evidence shows and what the model assumed?
- Does the analysis support the recommendation?

Opus 5.5 met this standard at low effort on many of the tasks tested.

*Cost accounting.* Deloitte includes the time people spend reviewing and correcting the output. In Bennett's words, "If we pay less for an answer but have to run it again or spend more time fixing it, the job can still cost us more."